A contractor's laptop defaults to a different AWS region than the one typed on the command line, and the storage apply for a public library's Claude-based reading-suggestion kiosk stops at once.

The Terraform file for a customer-held Amazon S3 bucket with Enterprise Frontier Safeguards (EFS) puts a precondition on the bucket resource: the AWS provider's region must equal the `region` variable. Otherwise the apply halts with nothing changed, and the error names both regions.

The fix is to give `AWS_REGION` and `region` the same value. For a repeat apply, that is the region used before. For a first apply, it is the region in the Claude Console's command. With no Console command, Anthropic recommends `us-east-1`. In bash or zsh:

```bash
AWS_REGION=us-east-1 terraform apply -var "bucket_name=<bucket name>" \
  -var "organization_id=<organization id>" -var "region=us-east-1"
```

If another company supplied the organization id, the contractor also passes `user_profile_id` with `-var`, unless the file already has it written in.